**Enterprise Admin Console: what it can't enforce alone**

The Enterprise Admin Console is where administrators manage an organization's Claude Desktop settings, but the console by itself doesn't hold a device to those settings. Claude Desktop applies the settings locally, and it keeps the sign-in in the application data directory that belongs to the user. Because of this, a user can leave the organization's settings, for example by signing out, by deleting the app data, or by configuring an inference provider of their own inside the app.